**Q: Is it accurate to tell staff that "everything about you in Claude is under our key" now that Claude Enterprise CMEK is active?**

No, that overstates what customer-managed encryption keys (CMEK) cover. Account data for users in your organization stays under Anthropic's key, including names, email addresses, profile pictures, and device names. Anthropic can also preserve specific records in three narrow cases, and those preserved records aren't encrypted with your key.

Searches are another gap. Some send the typed terms in the request URL, so the terms might be recorded in logs outside your key. Search boxes that look up projects, artifacts, or members by name, on the web and in the apps, work this way.